A real-estate listing writer runs on Claude Sonnet 4.6, and its maintainer is asked what a busy month costs: 20 million tokens of uncached property details in, 4 million tokens of listings out. Claude API pricing for Claude Sonnet 4.6 is $3 / MTok base input and $15 / MTok output, with MTok meaning a million tokens. The month totals $60 plus $60, or $120.

Should the agency's style guide move into the prompt cache as a stored prompt prefix, 5-minute cache writes cost $3.75 / MTok, 1-hour cache writes cost $6 / MTok, and cache hits cost $0.30 / MTok. Claude Sonnet 4.5 and Claude Sonnet 4 are listed at these same five rates. Sonnet 4.5 is retired except on Amazon Bedrock (bedrock-runtime), and Sonnet 4 is retired except on Claude Models on Google Cloud (Google managed).